A Claude Enterprise member might start a conversation in one Claude product, then start another in a second product and find a different model, even though the admin picked just one starting model for the whole organization. This can happen because a single setting may resolve differently on each surface, meaning each place where members use Claude; a product that lacks the selected model uses Anthropic's recommended one instead. The setting in question is the organization default model.